**Spreadsheet analyst quickstart as an approval reference**

The assistant-ui spreadsheet analyst quickstart demonstrates user approval of commands for Claude Managed Agents (beta). Every bash command that the agent wants to execute renders a gate with Allow and Deny options, placed inline in the chat, and the gate shows up before the command runs. Developers who want the same checkpoint in their own product can read the implementation in `managed-agents/assistant-ui`, part of the `anthropics/claude-quickstarts` GitHub repository.